**Confirming that examples did their job**

After you add sample messages and replies to a prompt on Claude Platform, three questions matter. Do Claude's replies have the format and tone you wanted? Did Claude invent anything? Did other details from the samples leak into the replies? To answer them, run the prompt several times and use a fresh message on every run, one that appears in none of the samples. Reading those replies is the first way to test a prompt with examples.